`subagents`, a member of the Managed Agents `multiagent_20261001` configuration, decides whether the agent can spawn session threads. When enabled, it has two parts. `inline_agents` is enabled or disabled and says whether the agent can define inline agents, which are not saved, when it spawns threads. `predefined_agents` lists saved agents it can spawn, each at a specific version. The Claude API returns this under `multiagent` from `POST /v1/agents` (beta, `anthropic-beta: managed-agents-2026-04-01`).

```json
{
  "subagents": {
    "type": "enabled",
    "inline_agents": {"type": "disabled"},
    "predefined_agents": [{"type": "agent", "id": "<agent id>", "version": 1}]
  }
}
```